**Briefing: Anthropic's "Zero Trust for AI agents" guide**

**Purpose.** "Zero Trust for AI agents" is a guide from Anthropic that shows how to apply the Zero Trust security approach to agentic deployments, meaning deployments of AI agents, while addressing current threat vectors.

**Status.** The guide reflects Anthropic's current thinking on agent security architecture. Anthropic offers it as a framework for readers' own evaluation. It is not legal, compliance, or security assurance for any particular environment.

**Coverage.** Four topics are listed, each framed as something the reader learns how to do:

1. Establish secure foundational capabilities through a tiered framework.
2. Identify trending threats with practical mitigation strategies.
3. Build an implementation workflow for deploying agents securely.
4. Run defensive operations at the speed autonomous threats demand.

**Audience.** The guide assigns its parts to two groups of readers. A CISO (chief information security officer) or other security leader is pointed to Parts I and II, which give the threat landscape and the compliance context. Parts III, IV, and V are written as implementation guidance for that leader's architects and engineers.

**How the pieces fit.** The division of parts lets one organization read the guide at two levels: leaders take the account of threats and compliance, and technical staff take the guidance on building. At both levels the same limit applies. The patterns and best practices are material for an organization to weigh for itself, and the guide gives no assurance about the security or compliance of a specific environment.